A 429 or 529 error on JSON output requests to Claude Opus 5.6 or Claude Sonnet 5.6 can come from compiling schemas too often. Both models may recompile a JSON output schema on a later request even though they compiled that exact schema before. The general pattern for the Claude API's structured outputs is simpler: a brand-new schema adds latency to its first request, and identical schemas are then served from a 24-hour cache. The work behind that extra first-request delay, and behind the possible errors on these two models, is schema compilation.